Artifact updates in Claude Code were changed in version 2.1.323 to ask the user first in two situations. One is that people outside the user's organization can see the artifact. The other is that Claude can't check who is able to see it. In both cases the prompt appears even under an allow rule.